**Choosing among Claude's products: a decision guide**

Claude Academy (academy.claude.com) offers learning material on five Anthropic products: Claude, Claude Cowork, Claude Code, Claude Tag, and Claude Platform. Each one suits a different kind of work, so the shape of the task points to the product worth studying first.

**Do you want to think something through in conversation?** Choose Claude. It acts as a thinking partner, and it fits jobs such as working through a problem, pressure-testing a draft, or making sense of a dataset.

**Do you want to hand a task off and do something else?** Choose Claude Cowork. You brief Claude on the task, step away, and come back to the results. The handed-off work can be steered from anywhere.

**Are you writing software?** Choose Claude Code. It supports planning, writing, debugging, and shipping code, wherever you code.

**Does the work belong to a team rather than to one person?** Choose Claude Tag. People tag Claude in Slack and delegate in the open, which keeps everyone in the loop.

**Should Claude become part of a product that you are building?** Choose Claude Platform. It takes developers from a first call to production with the API, Claude Console, and MCP.

Two pairs are easy to confuse. Claude Cowork and Claude Tag both involve delegation, but Claude Tag is the one for team work delegated openly in Slack. Claude Code and Claude Platform both serve developers, but Claude Code is for building software with Claude, while Claude Platform is for building Claude into your own products.